A revenue analyst named Devon supports three teams at a software company. Marketing hands him new prospects, sales tracks deals in progress, and account managers chase contracts that are about to expire. Before he suggests any add-on for Claude, he wants to know whether a single one is meant to cover all of these areas or only one of them.

The Tray.ai plugin for Claude names each of them. Its Claude marketplace listing says users can build and automate workflows across marketing leads, sales opportunities, orders, renewals and reporting, and it ends the list with "and more", so those five areas are examples and the list is open. Devon's prospects correspond to marketing leads, the deals to sales opportunities, and the expiring contracts to renewals. Orders and reporting, the remaining two named areas, fall within the same plugin.